An engineering manager let his team run Claude Code in auto mode and now wants numbers on how often the automatic check let a tool call through and how often it blocked one.

He filters Claude Code's `tool_decision` OpenTelemetry events to those where `classifier_verdict` is present. These show that the auto mode classifier allowed or blocked a call, or that Claude Code denied the call without getting a verdict from the classifier. In that last case, `classifier_verdict` is `"no_verdict"` or `"unavailable"`, so he can count those denials separately from real classifier blocks.

The attributes `permission_mode` and `tool_name` help group the results. For `classifier_category`, his team sets `OTEL_LOG_TOOL_DETAILS=1`, because that attribute appears only when the variable is set.